# Decision guide: ending an MCP extension

How a Model Context Protocol (MCP) extension ends depends on its stage. SEP-3392 (Extension Lifecycle, created 2026-09-25) sets these paths.

**Is the extension Experimental or Beta, and do its maintainers want to stop?**
Withdraw it. An Extension Maintainer, meaning a maintainer listed in the repository's `MAINTAINERS.md`, MAY withdraw an extension at either stage. It then moves to `specification/archived/`.

**Is it Experimental or Beta, and has it gone quiet?**
The Core Maintainers MAY archive it after six months in which no change was merged and its Working Group or Interest Group showed no activity. Both conditions are part of the rule.

**Is it Stable?**
Withdrawal and the inactivity rule cover only the two earlier stages. A Stable extension is a released, maintained piece of the MCP ecosystem outside the core specification, and it leaves that stage by promotion to Core or by deprecation. Deprecation needs an Extensions Track SEP, and it carries the same requirements, minimum window and Tier 1 SDK obligations that SEP-2596 sets for a core feature. During deprecation the specification remains under `specification/stable/`. It moves to `specification/archived/` only on removal.

**What is left afterwards?**
An archived extension retains its name, its identifier and its history. A notice at the top explains why it was archived.

**Should the repository be archived as well?**
That action belongs to the Core Maintainers. They archive a repository once every extension in it has been archived, so an `ext-<area>` repository that still holds an active extension has not met the condition. An `experimental-ext-<name>` repository is archived as a whole.